**If the EFS storage settings save without an error, is my bucket choice valid?**

*I'm reviewing a colleague's setup. They picked two different buckets and said the successful save proves it works.*

A successful save doesn't prove that. In Enterprise Frontier Safeguards (EFS, in beta), a workspace can use two storage settings. **Sealed Safety Data storage** holds prompts, responses and model reasoning encrypted in Anthropic's format. **Safety Case and Transcript storage** receives Safety Cases and Transcripts, the readable copies of a prompt and response.

When a workspace uses both settings, select the same bucket for each. A different bucket might not receive Transcripts and Safety Cases, even though the save succeeded. Ask your colleague to point both settings at one bucket.